To control cloud recording in the Zoom Video SDK for Web, an app first needs the object on which the recording methods live, since starting, stopping, pausing and resuming are all called there. Once the session is joined, the app asks the SDK client for it:

```javascript
const recordingClient = client.getRecordingClient();
await recordingClient.startCloudRecording();
```

This object is called the recording client, and `client.getRecordingClient()` is how the Zoom plugin's cloud recording guide obtains it.